**Our egress proxy demands a `Proxy-Authorization` header. Can a self-hosted Claude Code runner send one, and does that work together with an Agent Proxy?**

The header is supported, but the combination isn't. In a Claude Code self-hosted environment (public beta on Team and Enterprise plans), the runner that executes sessions on your hosts can add `Proxy-Authorization` to each connection it opens to your corporate egress proxy.

The related runner flags are `--proxy-authorization-command` and `--proxy-authorization-file`. Neither can be combined with the runner's `--agent-proxy-url` flag. That flag concerns the self-hosted Agent Proxy, a separate public beta proxy that you run in your network to add saved credentials to sessions' requests and that needs Claude Tag.